**Comparison: ways to read cost, tokens and spend in the Claude API**

Several GET endpoints in the Claude API's beta reference report what an organization has used or spent. They differ in the quantity measured, in how it is divided, and in whether the reference labels them [Legacy]. All paths below begin with `/v1/organizations`.

| Endpoint | Path | What it returns | Label |
|---|---|---|---|
| Get Cost Report | `/cost_report` | Claude API costs in USD, in daily buckets | [Legacy] |
| Get Cost By Dimension | `/analytics/cost` | Cost in USD across a date range, by dimension | none |
| Get Cost Over Time | `/analytics/cost_report` | Cost in USD over time, across a date range | [Legacy] |
| Get Per-User Cost | `/analytics/user_cost_report` | Per-user cost in USD, across a date range | [Legacy] |
| Get Token Usage By Dimension | `/analytics/usage` | Token usage across a date range, by dimension | none |
| Get Token Usage Over Time | `/analytics/usage_report` | Token usage over time, across a date range | [Legacy] |
| Get Per-User Token Usage | `/analytics/user_usage_report` | Per-user token usage, across a date range | [Legacy] |
| List Effective Spend Limits | `/spend_limits/effective` | Each member's effective spend limit and period-to-date spend | none |

Among the six analytics endpoints in the table, the four whose paths end in `_report` are the legacy ones. The two with short paths, `usage` and `cost`, break their figures out by dimension and carry no such label.

List Effective Spend Limits answers a different question from the cost reports. It pairs what a member has spent so far in the period with the limit that is in effect for that member.